**Design note: where state lives in a Slack bot on Claude Managed Agents**

The Claude Cookbook Slack data analyst bot is a Python process that talks to two services. Its Claude client is `Anthropic()`, and its Slack app is `App(token=os.environ["SLACK_BOT_TOKEN"])` from `slack_bolt`. It depends on `anthropic>=2.0.0`, `python-dotenv`, `slack_bolt`, `requests` and `markdown-to-mrkdwn`. This note covers what survives a restart of that process.

**Agent and environment survive.** The bot creates neither. The `data_analyst_agent.ipynb` notebook has to be run beforehand, and it saves three values to `.env`. At startup the bot checks them and raises an error when one is unset:

```python
for key in ("ANALYST_ENV_ID", "ANALYST_AGENT_ID", "ANALYST_AGENT_VERSION"):
    if not os.environ.get(key):
        raise RuntimeError(f"{key} not set. Run data_analyst_agent.ipynb first.")

ANALYST_AGENT = {
    "id": os.environ["ANALYST_AGENT_ID"],
    "version": int(os.environ["ANALYST_AGENT_VERSION"]),
}
ANALYST_ENV_ID = os.environ["ANALYST_ENV_ID"]
```

The agent is referenced by its ID plus a version converted to an integer, and the environment by its ID alone. Reusing both avoids re-provisioning each time the bot restarts.

**The thread mapping does not survive.** To route a follow-up reply to the right session, the bot records which Managed Agents session belongs to which Slack thread, keyed by the thread timestamp `thread_ts`:

```python
thread_sessions: dict[str, str] = {}
```

After a session is created, the bot stores `thread_sessions[thread_ts] = session.id`. Sessions stay open so that replies can continue them, but the dictionary exists only in memory.

**Changes for production.** Two changes are recommended. Persist the mapping from `thread_ts` to session ID, and archive sessions when their threads go stale.